To keep Claude Code from reading files outside the working directories, use `permissions.blockReadsOutsideWorkingDirectories`, which continues to block those reads after version 2.1.339 dropped the one-time question that came before the first of them. That release also turned more refusals into questions: when the safety check is unable to run, the user is asked about the action, or about a new host that a sandboxed command tries to reach. Both changes belong to auto mode.